**Q: I'm designing my first agent on the Claude Platform and the concepts are blurring together. What controls what Claude can see, what it can do, and how it handles hard problems?**

Each of those has its own mechanism on the Claude Platform. The context window bounds what Claude can see. Tools and permissions decide what Claude can do, and tool use is how you give it reach. Extended thinking lets Claude reason through hard problems. The Claude Academy course Claude Platform 101 starts from the context window, tools and permissions as first principles, then teaches tool use and extended thinking after the agent loop.